**Inference provider: what it determines on a self-hosted server**

The inference provider behind a self-hosted Claude Managed Agents server affects two parts of agent setup. It determines which web tools exist, meaning the tools with which agents search or fetch. Some fields of an agent definition, the place where an agent's model, system prompt, and versions are set, depend on it as well. Separately from the provider, web tools have to be turned on for the server before any agent can search or fetch.